`openshell-prover check` runs NVIDIA OpenShell's prover, a solver that decides whether a policy stays within a boundary policy, the most network access allowed. The openshell-policy project in anthropics/claude-quickstarts ran it on OpenShell 0.1.2 against the `candidate_effective_policy` (converted to YAML) that `GetDraftPolicy` returned for a pending proposal. Every endpoint in the gateway's policies, the proposal's rule included, carried both `port: 443` and `ports: [443]`. The prover answered `unsupported`:

```
candidate policy rule '<name>' has no unambiguous host and port
```

Every proposal was therefore unprovable.